**I'm new to MCP. Why not just set a `Cache-Control` header on responses instead of inventing a TTL field?**

Headers aren't always available. The Model Context Protocol is transport-agnostic: HTTP-based transports could theoretically use `Cache-Control`, but MCP also runs over stdio and supports pluggable transports that may have no HTTP headers. For that reason SEP-2549 ("TTL for List Results", created 2026-04-09) put the TTL, the time a result counts as fresh, into the JSON response body as `ttlMs`. A `tools/list` result looks like this in outline:

```
{ tools: [...], ttlMs: 300000 }
```

Because the value travels in the body, it works uniformly across all transports. The SEP is Final and kept as a historical record; the current MCP specification has the authoritative requirements.